**Why one set of steps serves two Opus models**

Disabling thinking with `thinking: {type: "disabled"}`, forcing tool choice, declaring `computer_20251124`, reading narration between tool calls from `text` blocks, and running under legacy zero data retention (Legacy ZDR) are all possible on both Claude Opus 5 and Claude Opus 4.8. Because of these shared traits, the steps for going from Claude Opus 5 to Claude Fable 5.2 also fit code on `claude-opus-4-8`. Learn the additional changes for Claude Opus 4.8 and earlier first, since they take precedence in any conflict.